**Does the server's memory limit matter when rolling back self-hosted Claude Managed Agents, or can I leave whatever the old files had?**

It matters, because a session that has outgrown the old release's limits ends permanently at its next turn. Whatever memory limit your server has now, repeat it in the old release's files. The place depends on how you deploy:

- **Kubernetes:** set it in `server.resources.limits.memory`.
- **Docker Compose:** set it on the server's service in the old `docker-compose.yml`.

Make this change while preparing the old release's files, which is a step shared by both rollback methods: redeploying the old release and restoring the database backup.